**Q: I already have 40 FAQ entries and a customer's question. I just need the entries sorted best-first. Which Voyage AI tool, and which model?**

Use a reranker. A Voyage AI reranker takes a query and a list of documents and returns the documents ranked by relevance to the query. Here the customer's question is the query, the FAQ entries are the documents, and you pass both to `rerank()`.

Start with `rerank-3`, which has the highest accuracy and is recommended for most applications. Its context length is 32,000 tokens. If latency and cost weigh more heavily for you, `rerank-3-lite` is optimized for those. Rerankers come from Voyage AI by MongoDB, an outside provider that developers on Claude Platform can use alongside its embedding models.